Leaving issues unaddressed for two months can cost a Model Context Protocol (MCP) SDK its tier. For Tier 1 SDKs there is a further risk: consistently failing to surface specification deprecations, a duty set by the Tier 1 SDK Obligations. In either case the decision belongs to the SDK Working Group, which puts the outcome and its rationale on record. Both grounds fall under tier relegation, alongside sustained conformance test failures.